# Worked example: giving a threaded agent a new tool list

An agent on Claude Sonnet 5.6 has been running in a message thread, the beta Claude Messages API feature that keeps a conversation on the server for a short time. The agent connects to an MCP server, and its history contains `thinking` blocks. After twenty turns the application wants to add a tool and revise the system prompt.

**Step 1: plan a new thread.** An existing thread cannot take new `system` or `tools` values. The application sends the entire conversation again, from its own copy, with `"thread": {"type": "create"}` and the revised values.

**Step 2: check the model.** Altering `system` or `tools` this way invalidates earlier `thinking` and `redacted_thinking` blocks on Claude Fable 5.2, Claude Mythos 5.2, Claude Fable 5.1, Claude Mythos 5.1, Claude Opus 5.6, Claude Opus 5.5, Claude Sonnet 5.6, Claude Sonnet 5.5 and Claude Haiku 5.5. Claude Sonnet 5.6 is among them, so resending the history untouched risks a 400.

**Step 3: filter the history.** The application removes all blocks of both types before sending. Claude Sonnet 5.6 then replies without access to that earlier reasoning.

**Step 4: include the MCP configuration.** The create request carries `mcp_servers`, and so does each later request that uses the server, because threads retain neither server URLs nor tokens. Had the agent used a container, `container` would be resent for the same reason: its `id` is not stored.

**Step 5: continue.** The next request sends only new messages, sets `previous_message_id` in `thread` to the new response's `id`, and leaves `system` and `tools` out.